**Freshness in breakdown-diagnosis**

The `breakdown-diagnosis` skill of Claude for Manufacturing says that what actually changes without a CMMS (computerized maintenance management system) connector is freshness. In its words, "A breakdown is a real-time event and a nightly export is not." For a machine that went down twenty minutes ago, the most recent tickets, which are often the most relevant ones, have not reached the data yet. The skill instructs Claude to say so rather than let the history look current.